Three regional subsidiaries of a fitness-club chain each have a Claude organization, and a developer wants one report with a row per security recommendation and a column per region. Her first draft included a hand-made lookup to match items between regions.

Security posture in claude.ai makes the lookup unnecessary. It evaluates controls, each one a recommended setting or practice such as single sign-on. Every control has a display name and an identifier, and the identifier is the same for every organization, so `sso_enabled` can key the same row in all three regions.

The Compliance API's current-results endpoint reads one organization per call and gives each listed control's `id` and `display_name`. A control can also have a current value (`current_value`) and a recommended value (`desired_state`), so her report should treat both as optional.